**Pinning a version or pointing at the owning agent**

To use one specific version of another agent in a Claude Managed Agents multiagent setup (beta Create Agent endpoint, `POST /v1/agents`, header value `managed-agents-2026-04-01`), send its ID, between 1 and 128 characters, with a version number of 1 or higher. Dropping the number selects the latest version. That object has `"type": "agent"`. When the configuration needs to name its own owner, a sentinel entry does so without any ID and is turned into a concrete agent reference server-side. The sentinel is `{"type": "self"}`.

```json
{"type": "agent", "id": "<agent-id>"}
```